To feed Claude API reference material into her editor, Noor, who builds a birdwatching log app, wrote a script that downloads web pages and strips out the HTML tags. Tables come out mangled, and the script needs constant patching.

The tag stripping can go. Current Claude Platform documentation lives on platform.claude.com, with English pages under `https://platform.claude.com/docs/en/`, and any docs URL ending in `.md` returns the page as Markdown. A single request gives her clean text:

```bash
curl https://platform.claude.com/docs/en/about-claude/models/overview.md
```

A web fetch tool can request the same address. For an agent working in a session, this direct fetch is the fallback: the recommended route is the Claude Platform docs MCP server, a server that gives the agent tools such as `search_docs` and `get_doc`, whenever those tools are available.